**Q: Same ETF, dozens of households. Can portfolio-rebalance-review batch it?**

It can't. Trading the same security across many households at once is called block trading, and it is out of scope for the portfolio-rebalance-review skill in Anthropic's Claude for Financial Advisors plugin, because the skill has a single-household design. As part of the execution feasibility check that comes before a draft rebalance plan is finalized, the skill tells Claude to note block trading as a known limitation. Claude is also told not to attempt to aggregate trades across households, so the plan covers only the subject the advisor named.